**Spend cap in Linked billing**

An app's spend cap is an amount in US dollars that limits what the app can bill one customer each month through Linked billing, the Claude Platform beta feature for charging Claude API usage to a customer's organization. The approval page labels it a monthly spend limit. It is separate from the organization's **Monthly spend limit**, which is set under Spend limits and covers all of the organization's usage. The app's cap can be higher than that organization-wide limit.